**Container expiration: what the Claude API does with the request**

Expiration ends the reusable life of a code execution tool container 30 days after it was created. When a Claude API request names an expired container in its `container` parameter, the API returns an error instead of restoring the sandbox. This differs from a checkpointed container, which has only been idle and is restored on request. To continue, resend the same request with `container` omitted, and the API provides a new container.